**Some of my tool results are still marked as running. Does the thread helper rewrite them if it has to resend the conversation?**

No. With async tools, the Claude SDK's helper for message threads (beta, header `message-threads-2026-08-12`) resends two kinds of block exactly as you originally sent them. One is a `tool_result` block with `status: "running"`. The other is a later block for such a call.

This applies during a replay, which is when the helper sends the full conversation in a new create request because a continue request failed with `thread_not_found`, `thread_already_continued`, or `thread_continue_in_flight`. Also remember that if a helper call fails before a response starts, the messages given to that call are dropped, and you need to send them again.